"Career exploration & self-discovery" is the exercise in Claude Academy's "AI in career planning" lesson, part of the AI Fluency for Students course. The student carries it out in a conversation with Claude or another AI of their choice. It has four stages: setting up the conversation, gathering information with AI, self-reflection with AI guidance, and creating a career map. The estimated time is 15 minutes, which is only a guideline.